**Q: We've locked Claude Code down with permission rules, hooks, network policy and a marketplace allowlist. Does all that add up to a sandbox for mods?**

No. A mod is a plugin that runs code inside Claude Code, and none of your existing controls sandboxes it. That holds for permission rules, hooks, network policy, plugin restrictions, trust prompts and safe mode alike. Each of them limits something specific, such as whether a mod can be installed or when it loads. Once you allow a mod, it runs as the user, with that user's access to files, processes and the network. If that access is too much, refuse user-installed mods by setting the `allowManagedModsOnly` option in managed settings.